# Troubleshooting custom skills for Claude: validation, triggering and upload

A custom skill is a folder with a `SKILL.md` file whose frontmatter contains `name` and `description`. These entries cover problems between writing one and adding it to claude.ai or the Claude desktop app.

**`skills-ref validate ./my-skill` prints problems instead of `Valid skill: ./my-skill`.**
The `skills-ref` tool lists each problem it finds in the frontmatter. Examples are a `name` that doesn't match the directory and a field that the Agent Skills specification doesn't define. Fix each item and run the command again from the folder that contains the skill directory.

**In Claude Code, Claude ignores the skill.**
You described a task the skill should handle, and Claude didn't use it. Revise the `description`, then try such a task again. Typing `/my-skill` runs the skill directly.

**The upload choice is missing on a Team or Enterprise plan.**
Skills have to be turned on, and the organization's toggle named **User-created skills** or **Members can create plugins** has to be on. When that toggle blocks uploads, the option doesn't appear. Ask an Owner to change it.

**The toggle is on, but the choice is still missing on Enterprise.**
Check your custom roles. If you have any, at least one needs to include **Create skills**. Without it the upload choice stays hidden, and an Owner is again the person to ask.

**You don't have a ZIP.**
A ZIP is one of three formats the upload takes. A `.skill` file works, and so does a single `.md` file, provided its frontmatter has both the `name` and `description` fields.